**Q: Pressing `Esc` at a Claude Code permission prompt always logs as an abort, right?**

Not always, because it depends on the prompt. In the `source` attribute of the `claude_code.tool_decision` OpenTelemetry event, `Esc` at a Bash, PowerShell or file permission prompt in the interactive CLI is logged as `"user_reject"`, the same value as choosing "No".

`"user_abort"` means the user dismissed a prompt without answering, for example with `Esc` at an MCP tool or WebFetch prompt. In Agent SDK and non-interactive `-p` sessions, it also covers interrupting the turn while a `canUseTool` or `--permission-prompt-tool` permission request is pending. Claude Code treats both values as rejects.